If a newer model's default costs more per success, the upgrade can still be tested at reduced effort, the per-request Claude Platform control that exchanges cost for intelligence. Anthropic's baseline was Claude Opus 4.8 at its shipped defaults on a 478-problem subset of SWE-bench Pro. Its successor was more expensive per solved task when left at default effort. One run of another configuration scored above the baseline on that benchmark while spending about 30% as much per solved task: Claude Opus 5 at `low`.